**Why sizing the token limit to the expected answer falls short**

Estimating how long a document will be and capping the request at that length leaves no space for the model's thinking. At `xhigh` or `max` effort, Claude Fable 5.1 can reason at length first, and those tokens draw on the same allowance as the answer. If the allowance runs out mid-answer, the user gets a truncated response and has to start over. The parameter to raise, with room for both parts, is `max_tokens`.